When an inference workload on Claude Platform on AWS grows to manage memory stores, vaults or webhooks, `AnthropicInferenceAccess` no longer suffices, since it grants no Claude Managed Agents write action. The workload needs a policy with the same inference actions plus all Managed Agents actions, which also span agents, sessions, environments and self-hosted environment work. `AnthropicLimitedAccess` is the AWS managed policy that does this. The `Get*` and `List*` wildcards come along with their wide read scope, and Claude Console entry through `AssumeConsole` is allowed only conditionally.